A procurement team has Claude gather supplier prices by opening vendor websites on a virtual desktop. A reviewer notices that one page shows a banner image with text telling automated agents to do something unrelated.

That is prompt injection: instructions planted in content that the model reads. Jailbreaks and prompt injection can affect Claude's computer use tool as they can any frontier AI system, and the instructions may be embedded in webpages or in images. An agent that looks at screenshots of outside sites is exposed to both routes.

The team should apply the tool's security precautions and always carefully review and verify the actions Claude took and the logs it left. Human oversight is also required for two kinds of task: those that demand perfect precision and those that involve sensitive user information. Neither should be handed to computer use unattended.